An office manager at an architecture firm has been asked to list every Zoom call she hosted last quarter, and she wants it as a spreadsheet. Her IT colleague starts from the usage reporting guide in the Zoom plugin for Claude. Its example function `exportMeetingsToCSV(fromDate, toDate, outputPath)` gathers the meetings in a date range from `GET https://api.zoom.us/v2/report/users/me/meetings`:

```javascript
const response = await axios.get(
  'https://api.zoom.us/v2/report/users/me/meetings',
  {
    params: {
      from: fromDate,
      to: toDate,
      page_size: 300,
      next_page_token: nextPageToken
    },
    headers: { 'Authorization': `Bearer ${accessToken}` }
  }
);
```

The `from` and `to` parameters set the range, `page_size: 300` sets the page size, and `next_page_token` selects which page of results to fetch. The access token travels as a Bearer token in the `Authorization` header. The guide's prerequisites are an admin or owner account and the `report:read` scope.